The Anthropic organization behind Claude Models on Google Cloud (Anthropic managed) is a new one, created during setup for your Google Cloud project. It stands apart from any Anthropic organization your company already has, and a Claude Enterprise organization is no exception. When you click **Open Claude Console** on the Claude page in the Google Cloud console, the browser lands on `platform.claude.com` with you signed in to this new organization.